A single added line repairs a v2-style request builder when Java code moves to the Claude API Java SDK version for API version `2026-10-21`. A chain that sets only the HTTP method now fails at `build()` with an `IllegalStateException`, because a request must say which base URL it targets. The line that supplies it is `.baseUrl("https://api.anthropic.com")` on the `HttpRequest` builder.

```java
// Before
HttpRequest request = HttpRequest.builder()
    .method(HttpMethod.GET)
    .build();

// After
HttpRequest request = HttpRequest.builder()
    .method(HttpMethod.GET)
    .baseUrl("https://api.anthropic.com")
    .build();
```